A support lead testing a finance chatbot wants users to see when the assistant looks something up or runs a calculation, without long logs filling the conversation. He asks the developer whether that activity even reaches the browser.

It does in the copilot-kit-ag-ui quickstart from the anthropics/claude-quickstarts repository. The `@ag-ui/claude-managed-agents` adapter, which translates between Claude Managed Agents and the AG-UI protocol, emits `TOOL_CALL_*` events for the app's chart tools and also for built-in tool use: web_search, bash and file operations.

On the frontend, `useRenderTool` is how CopilotKit maps a tool call to a React component. The file `web/src/viz/renderers.tsx` includes a wildcard `useRenderTool` registration that renders each built-in call as a compact, expandable activity row named `ToolActivity`. A user can open the row or leave it collapsed.